**Is there a deadline on a Message Batch?**

*I figured a Claude batch just keeps grinding until every request is done, however long that takes. True?*

No, a batch in the Message Batches API has a 24-hour expiration. Most batches finish in less than 1 hour, but if the batch hits that 24-hour mark while a request still hasn't been sent to the model, that request gets the result type `expired`. You aren't billed for it.

Since each request has its own result, your code can pick out the expired ones by `custom_id`, the identifier you gave each request. With the Python SDK:

```python
import anthropic

client = anthropic.Anthropic()

for result in client.messages.batches.results("msgbatch_01HkcTjaV5uDC8jWR4ZsDV8d"):
    if result.result.type == "expired":
        print(f"Request expired {result.custom_id}")
```